**Q: So if I'm reading this correctly, inference hooks gets switched on one time for the whole organization, and not product by product?**

Correct. Inference hooks, the inline data loss prevention feature for Claude Enterprise, is turned on once at the organization level. That single configuration applies to Claude Enterprise surfaces such as chat, Claude Code and Cowork, along with additional Claude Enterprise products. It also extends to tool calls made through MCP connectors, skills and plugins. With it enabled, the organization's security server gives an allow or deny verdict on prompts and tool responses before they reach the model. Anthropic made the feature available in beta on August 5, 2026.